The systems manager who set up Claude for Government at a water authority is retiring next month. His director asks who else can manage the agency's deployment after he leaves, and nobody in the room knows.

The answer is on one page of the web portal. A deployment is called a tenant, and the people who manage it are tenant administrators. The manager selects **Switch to tenant view** in the portal's footer, goes to **Settings**, and opens **Admins**, where the tenant administrators are listed. A tenant should keep at least two of them. If the list shows only him and one colleague, his departure would leave one, so the authority needs another tenant administrator in place to stay at two.